The accountants, recruiters and sales staff at Priyanka's company have never opened a terminal, and she has to roll Claude out to several hundred of them. She also wants CloudTrail to attribute activity to each person and not to one shared key.

In-app AWS sign-in is the Amazon Bedrock approach in Claude Desktop on 3P that is meant for this case: a broad rollout to users without AWS tooling. Priyanka configures it with the `inferenceBedrockSso*` keys. Each user then signs in through IAM Identity Center from inside the app. The devices need no AWS CLI and have no other prerequisite, and CloudTrail receives a per-user identity for each person who signs in.